Two C# services power a travel-booking chatbot, one on `claude-sonnet-5-5` and one on `claude-sonnet-5-6`. The developer plans to share a single setting that names `claude-opus-4-8` as the backup model for declined requests.

That choice isn't allowed for these models in the array form of server-side refusal fallback, the beta option where a request lists its fallback models by name. A `claude-sonnet-5-5` request may name only `claude-sonnet-5`. A `claude-sonnet-5-6` request may name only `claude-sonnet-5-5` and `claude-sonnet-5`.

Since `claude-sonnet-5` is permitted for both, it works as the shared value. In the Anthropic C# SDK, on a `client.Beta.Messages` call:

```csharp
Fallbacks = new([new("claude-sonnet-5")]),
Betas = ["server-side-fallback-2026-07-01"],
```

Server-side fallback is documented only for the Claude API and Claude Models on Google Cloud (Anthropic managed).